Mei, a student making her first open-source contribution, is setting up a fresh machine. She would like to test her change to the Anthropic Terraform provider for backward compatibility before she opens a pull request, and she needs to know what to install.

Two tools are required to run tfcompat, the breaking-change check in the anthropics/terraform-provider-anthropic repository: Go, and Terraform 1.15 or later. The check is started with `go run`, and it runs Terraform's validate and plan under two builds of the provider, one from the base branch and one from her change. If the Terraform on Mei's machine is older than 1.15, she has to upgrade it first. With both tools in place, she can run the check from the repository root, using the code in `tools/tfcompat/`.